**Poll handles in the earlier MCP design**

Under the `2025-11-25` Model Context Protocol specification, a party receiving a tool call, an elicitation request, or a sampling request did not have to block until the final result existed. It could return a handle for the requester to poll. This alternate execution mode was the experimental `tasks` feature. That description comes from SEP-2663, the Tasks Extension proposal created on 2026-04-27, which moves tasks out of the core and drops client-hosted elicitation and sampling tasks.